The triage agent already exists. A colleague at a veterinary-booking company built it months ago with an SDK script, and it has no file in the repository. A developer now wants her new scheduled job to run that same agent in an environment she does keep as a file.

Files synced by `ant apply` (Anthropic's `ant` CLI, 2.18.0 or later) normally point to other Claude Managed Agents resources by relative path. For a resource those files don't manage, she writes its ID instead, such as `agent_01...` or `env_01...`. Her deployment's frontmatter mixes both forms:

```yaml
agent: agent_01...
environment_id: ../environments/cloud.yaml
```

Anything else is sent as written, so she should copy the ID exactly. Writing a new file that describes her colleague's agent would be the wrong move, because `ant apply` would create a second agent.